**What browsing activity draws down usage in Claude**

Usage limits in the Claude apps are consumed both when Claude searches the internet and when it reads a page from a URL that the user supplied. The first activity is web search and the second is web fetch, and neither is exempt. Free users can conserve capacity by toggling web search off in conversations that need no current information, and by considering whether a linked article needs full analysis or only its key points. The new Claude experience has no web search toggle.